When a Claude API call in a Claude Managed Agents (beta) sandbox depends on another organization's API key or access token and cannot be relocated, there is a way to make that credential work as the session organization's own would. It does not help with calls that fail regardless of which organization's key is used, nor with triggering another organization's Claude Code routine, whose token remains a foreign key. For the remaining calls, add the credential's owner to your list of trusted organizations.